# Code review: matching users from Claude-issued assertions

This pseudocode comes from the token endpoint of a connector supporting Enterprise Managed Auth, the feature on Claude Team and Enterprise plans in which Claude presents a signed identity assertion instead of sending users through OAuth consent. It runs after a Claude-issued assertion has passed validation and resolved to a workspace, the customer's tenant in the product.

```text
address = remove dots and plus tag from assertion.email
user = workspace member whose email equals address
if no user:
    user = create account for address
if user has no seat:
    return error "invalid_grant"
issue access token
```

**Line 1: don't rewrite the address.** Using `email` rather than the opaque `sub` is right for this kind of assertion. The comparison must use the whole address with dots and plus tags preserved, so `alex+ops@example.com` and `alex@example.com` stay distinct. Only letter case is ignored, which line 2 also needs to handle.

**Line 2: check verification.** A match counts only when the service has verified this user's email address, or the address is on a domain the workspace has verified. Issuer URLs aren't secret, so someone can register another customer's issuer in a workspace they control.

**Lines 3 and 4: creation is conditional.** The `email` claim gives the Claude account address of a current member of the issuer's Claude organization, who may not belong to the workspace. Create an account only if the workspace has verified the address's domain with the service. Otherwise reject the request.

**Line 6: wrong error.** A valid assertion refused for a missing seat or missing membership gets `access_denied`, following ID-JAG section 4.4.3. The identity provider-issued branch needs the same code. Add an `error_description` naming the cause, since administrators see that text when they test the connection.